**Q: I'm new to Claude Managed Agents. If I pick the `multiagent_20261001` type and don't list any workers, the agent has nobody to delegate to, right?**

It can still delegate. On `multiagent_20261001` in Managed Agents (beta), the `subagents` setting is enabled by default, and so is the `inline_agents` setting nested inside it. Inline agents are agents that the coordinator defines itself, as opposed to ones you put on its roster. With the defaults left alone, your agent is able to define an agent and hand work to it.

If you don't want that, set `subagents.inline_agents` to `{"type": "disabled"}`, which stops self-defined subagents and keeps any roster. Dynamic workflows are a separate setting, `workflows`, that is also on by default for this type.